A type list with `null`, combined with the `required` keyword, is the good-practice way to model a value that an input might lack in Claude structured outputs. It helps avoid losing values on any model. On Claude 5.5 and earlier models, each property that allows `null` counts toward the limit on union types. In this schema, `phone` is required but may be `null`:

```json
{
  "type": "object",
  "properties": {
    "name": { "type": "string" },
    "phone": { "type": ["string", "null"] }
  },
  "required": ["name", "phone"],
  "additionalProperties": false
}
```